# From Tour to Assembly: The Breakouts in Anthropic's Agent SDK Workshop

Anthropic's Agent SDK workshop, kept in the `anthropics/agent-sdk-workshop` repository, teaches agent building in stages. The guided demo in `01-guided-demo` works like a tour: the participant flips a switch and watches what happens. The breakouts in `02-breakouts` hand over more control. Each participant chooses a use case, receives a box of ready-made components (tools and sub-agents), decides which ones to combine, and writes the instructions for the result. Nobody writes code in a breakout. The effort goes into selecting components, writing prompts and iterating quickly.

One breakout is a bridge between the two stages. `00-warmup/` reuses the briefing task from the guided demo, so the participant can feel the transition on a familiar job. Anyone new to breakouts should begin there.

All breakouts share one layout:

```
{breakout}/
├── config.py
├── run.py
├── README.md
└── data/
```

- `config.py` holds the component picks and the system prompt, and it is the file that the participant edits.
- `run.py` is the entry point and should be left untouched.
- `README.md` describes the scenario, supplies test prompts and suggests what to try.
- `data/` contains the mock JSON that the tools read.

Underneath, every breakout runs on the same shared framework in `_shared/`. The link to the earlier stage is visible in the Python code there. The function `_build_options()` in `_shared/agent_base.py` turns a breakout's config into SDK options, using the same pattern as `build_options()` in `01-guided-demo/agent.py`. Participants who finish early can compare the two functions to understand the plumbing.